`maxRetries: 0`, given to the client constructor of the Anthropic PHP SDK, switches off automatic retries as the default for all Claude API requests sent by that client. The value is wrapped in `RequestOptions::with(...)` and passed as the `requestOptions` named argument:

```php
use Anthropic\RequestOptions;

$client = new Client(requestOptions: RequestOptions::with(maxRetries: 0));
```

Without this setting, the SDK retries certain errors, such as 429 Too Many Requests and 5xx server errors, up to two times.